# Code review: a Python summarizer for Claude API compliance activities

This Python function summarizes one item from the `data` array returned by `GET /v1/compliance/activities`.

```python
def summarize(a):
    t = a.get("type")
    if t == "platform_oauth_connection_revoked":
        return f"Revoked by a person: {a['actor']}"
    if t == "platform_organization_created":
        return f"New org {a['created_organization_id']}"
    if t == "platform_service_account_created":
        assert a["organization_role"] in ("admin", "developer")
        return f"Service account role {a['organization_role']}"
```

**Revocation branch.** The wording assumes that a human revoked the OAuth connection (the consent given to an app). With `reason` equal to `refresh_token_reused`, nobody acted: a refresh token from this connection was presented after being replaced or revoked, and the actor is a system actor. With `superseded`, the actor is a member, but what that member did was approve the same app again, and the newer approval ended this connection. Check `a.get("reason")` before choosing a message.

**Organization branch.** The activity means that an owner created a Claude Console organization under the same parent organization. `created_organization_id` is deprecated, and `created_organization_uuid` replaces it. The UUID is optional and unset on events that predate the field, so keep a fallback:

```python
org = a.get("created_organization_uuid") or a["created_organization_id"]
```

The summary would also be more useful with `admin_email`, the address of the new organization's initial administrator, and `parent_organization_id`, the parent shared by both organizations (such as "parent_org_01HX...").

**Service account branch.** Remove the assertion. `organization_role`, the role the account was created with, is typically "admin" or "developer", but an unrecognized role is recorded verbatim, so other strings can arrive.